**Q: I've got extended thinking working with `client.messages.create` on Claude Sonnet 5.5, and now I'd like output to arrive as it's generated. Do I need different thinking settings for streaming?**

No, the settings carry over. In the Anthropic Python SDK, open `client.messages.stream` in a `with` statement and pass the same `thinking` and `output_config` parameters as in the non-streaming call:

```python
import anthropic

client = anthropic.Anthropic()
with client.messages.stream(
    model="claude-sonnet-5-5",
    max_tokens=16000,
    thinking={"type": "adaptive", "display": "summarized"},
    output_config={"effort": "xhigh"},
    messages=[{"role": "user", "content": "Schedule five talks in five slots."}],
) as stream:
    for event in stream:
        if event.type == "content_block_delta":
            if event.delta.type == "thinking_delta":
                print(event.delta.thinking, end="", flush=True)
            elif event.delta.type == "text_delta":
                print(event.delta.text, end="", flush=True)
```

The `"summarized"` display returns a summary of Claude Sonnet 5.5's thinking, where the default `"omitted"` gives empty thinking text. Summarized reasoning arrives in `thinking_delta` deltas and the answer in `text_delta` deltas.